**`allowedWorkspaceFolders` and project folders in Claude Desktop chats**

`allowedWorkspaceFolders` is a Claude Desktop managed configuration key that holds a list of folders. Claude Desktop v2.19675.1, released on 2026-10-05, extended its reach to chats. From that release, when the key was set, it also limited which of a project's folders a chat could read. A chat could read only those project folders that lie inside one of the listed folders.